**New to message threads here. A fallback model answered one turn, and I can't find that turn stored in the thread. Did I misconfigure something?**

Nothing is misconfigured. With server-side fallback (beta, `server-side-fallback-2026-07-01`), turns written by a fallback model are not stored in message threads. Two more rules come with this pairing: `fallbacks` is all or nothing across a thread, present on each request or absent from all of them, and the API may skip one of the fallback models.

If your app also uses the tool runner, watch the streaming mode. Non-streaming runs work with `fallbacks`, whereas a streamed run can fail once a fallback has happened.